Marisol runs a small bakery and asks Claude for a weekly newsletter by typing "write my newsletter." One week the draft reads like a sales flyer and the next like a diary entry, so she rewrites most of it by hand.

Her prompt leaves every decision to Claude's interpretation. One of the most effective ways to improve Claude's results is to be specific, which means adding clear guidelines or steps that direct Claude toward the output she has in mind. Marisol can keep her request and attach what she actually wants:

```
Write this week's newsletter for my bakery.

Guidelines:
1. Keep it under 300 words
2. Open with the new seasonal item
3. End with the weekend opening hours
```

Length, opening and ending are now stated in the prompt, so Claude no longer has to guess them.